**I assumed the only way to get faster Claude responses was dropping to a smaller model. Is that right?**

Choosing a different model is one option, but not the only one. The Claude Cookbook notebook "Latency Optimization on the Claude API" groups model, effort, and thinking together as a latency lever. You can speed up output with fast mode, tune effort per request or per turn, or choose a different model and decide whether it thinks.

In the notebook's Python code, fast mode is used on Opus 5.5 only, requires a beta, and doubles every token rate at the October 16, 2026 list prices. Effort and fast mode are set as request parameters:

```python
kw = {"model": "claude-opus-5-5", "output_config": {"effort": "medium"}}
kw |= {"speed": "fast", "betas": ["fast-mode-2026-02-01"]}
```